A market researcher's agent farms out competitor write-ups to helper agents, some of them working in the background. Near the end of a run she finds `Budget limit reached` in the output and notices that two background helpers never finished. She had believed her spending ceiling applied only to the main agent.

The budget cap in the Claude Agent SDK, `max_budget_usd` in Python or `maxBudgetUsd` in TypeScript, covers subagents, which are the helper agents that the main one spawns. Their spend counts toward the same total. Once spend reaches the cap, an attempt to spawn another subagent fails with `Budget limit reached`, and Claude Code stops any background subagents that are still running. Both of her symptoms follow from that. These cap-enforcement behaviors require Claude Code v2.1.217 or later. She should size the cap for the main agent and all its subagents together.